A bicycle parts shop has seen a week of complaints. Several shoppers say they could not finish buying, others report rejected cards, and the usual shipping and refund questions keep arriving. Deshawn, the operations manager, needs to sort the pile and give the freelancer who maintains the WordPress site something concrete to work from.

According to its listing in the Claude marketplace, the WooCommerce Customer Support by Chatway plugin covers each part of that job. The listing says the plugin identifies checkout issues, payment failures and lost sales opportunities. It also drafts personalized replies to order, shipping and refund questions, prioritizes tickets, and generates reports for the user's WordPress developer.

Deshawn could ask Claude, with the plugin added, to prioritize the tickets, draft replies and produce the developer report. The material comes from Chatway conversations, because the plugin has no direct access to live orders.